A QA engineer wants Claude Code to refuse to wrap up while the test suite is red. He has seen several JSON shapes for hooks, the handlers Claude Code runs at lifecycle events, and isn't sure which one the end-of-turn `Stop` event reads.

`Stop` belongs to the group that uses a top-level `decision` field with `"block"` and a `reason`. The full group is `UserPromptSubmit`, `UserPromptExpansion`, `PostToolUse`, `PostToolUseFailure`, `PostToolBatch`, `Stop`, `SubagentStop`, `ConfigChange` and `PreCompact`. His hook exits 0 and prints:

```json
{
  "decision": "block",
  "reason": "Test suite must pass before proceeding"
}
```

He shouldn't copy this shape to every event. `PreToolUse`, for instance, expresses its decision through `permissionDecision` inside `hookSpecificOutput`.